**Q: Finance tools in the Claude tool-search embeddings demo: which ones, and which arguments are mandatory?**

There are four in the Python tool library of the Claude Cookbook recipe "Tool search with embeddings". A parameter is mandatory when it appears in the `required` list of the tool's `input_schema`.

| Tool | Required | Optional |
|---|---|---|
| `get_stock_price` | `ticker` | `include_history` (boolean) |
| `convert_currency` | `amount`, `from_currency`, `to_currency` | none |
| `calculate_compound_interest` | `principal`, `rate`, `years` | `frequency` |
| `get_market_news` | `query` | `limit` |

Only `convert_currency` requires every parameter that it defines. Each of the other three has exactly one optional parameter. For `calculate_compound_interest`, `rate` is the annual interest rate expressed as a percentage, and for `get_market_news`, `limit` is the maximum number of news articles to return.